**Update User Profile on Google Cloud (Anthropic managed)**

On Google Cloud (Anthropic managed), the beta Update User Profile endpoint for changing a Claude user profile lives under `claude.googleapis.com`. The URL contains the Google Cloud project, then `locations/global/claudeOrganization/invoke`, and then the path `v1/user_profiles/$USER_PROFILE_ID`. The request sends `anthropic-version: 2026-10-21` and an `Authorization` header whose bearer token comes from `gcloud auth application-default print-access-token`.

```bash
curl https://claude.googleapis.com/v1/projects/$ANTHROPIC_GOOGLE_CLOUD_PROJECT/locations/global/claudeOrganization/invoke/v1/user_profiles/$USER_PROFILE_ID \
    -H 'Content-Type: application/json' \
    -H 'anthropic-version: 2026-10-21' \
    -H "Authorization: Bearer $(gcloud auth application-default print-access-token)" \
    -d '{
          "external_user_details": {
            "account_status": "suspended"
          }
        }'
```